**What levers do I have over the shape of Claude's answers?**

*Total beginner with the Claude API here. Before I start guessing, is there a short list of prompt techniques that actually change how responses are laid out?*

Four techniques work particularly well. First, state what you want Claude to do, not what it should avoid. Second, use an XML format indicator, meaning a descriptively named tag that you ask Claude to write inside, such as `<smoothly_flowing_prose_paragraphs>`. Third, write your prompt in the style you hope to get back, since its formatting might influence the reply. Fourth, when your preferences are specific, give detailed and explicit guidance about Markdown and other formatting. Take care with that last one: depending on the model, a very strict prompt can suppress structure that the content needs.